Before adding a project filter to a remote session query in the Claude Compliance API, look at the other filters on the request. `GET /v1/compliance/apps/sessions/remote` (remote sessions run in the cloud) then needs precisely one organization ID and must carry no user filter. Breaking either rule yields a 400 `invalid_request_error` with one of these messages:

```text
project_ids[] requires exactly one organization_ids[] value.
```

```text
project_ids[] cannot be combined with user_ids[].
```

Neither response calls for a plain retry; the request has to be corrected first.